**Q: I get how Claude Code skills work mechanically, but I'm staring at an empty directory. What kinds of things are they actually good for?**

They work best for specialized knowledge attached to a specific task. Good candidates include:

- the code review standards your team follows
- the commit message formats you prefer
- your organization's brand guidelines
- documentation templates for specific types of docs
- debugging checklists for particular frameworks

Each of these matters for one kind of request and not for the rest, which fits how skills behave: Claude Code loads a skill on demand when its description matches what you asked. An instruction that must apply in every conversation, like always using TypeScript's strict mode, goes in CLAUDE.md instead.